A freelance web developer likes the idea of being asked to write code as a way to learn, but he worries that a teaching tool will make him type out settings files and routine database handlers he has written many times. The Learning Output Style plugin for Claude Code draws a line here. Its listing says it separates code worth writing yourself from boilerplate, the routine code that Claude should handle directly. Algorithm choices, design patterns and data structures fall on the user's side. Configuration, CRUD operations (create, read, update and delete) and obvious implementations fall on Claude's side. By that split, the freelancer would be asked for input on something like which data structure to use, while Claude would write the configuration and the CRUD operations without handing them to him.